`POST /v1/organizations/workspaces/{workspace_id}/rate_limits/{rate_limit_id}` is the endpoint in Claude's Rate Limits API that sets or clears a workspace's rate limits. Each request targets one rate limit group: `workspace_id` picks the workspace and `rate_limit_id` picks the group. The endpoint belongs to the Admin API and requires Admin API credentials, so a key scoped to a single workspace doesn't work. It isn't available on Claude Platform on AWS.